The maintainer of a music mastering app has a `master_track` tool with a carefully tuned description and schema. Mastering takes minutes, and she wants to report its result later without stalling Claude. She expects to rewrite the tool and hunt down a beta header.

Neither is needed. Async tools on the Claude Messages API let an application answer a slow call with `status: "running"` and deliver the outcome afterwards. The custom tool's definition stays as it is, and the feature has no beta header of its own. The one addition is the wait tool, which Claude calls when it has nothing more to do or say until a result comes in:

```json
"tools": [
  {
    "name": "master_track",
    "description": "Master one audio track. A run takes minutes.",
    "input_schema": { "type": "object", "properties": { "track": { "type": "string" } }, "required": ["track"] }
  },
  { "type": "wait_20261101", "name": "wait" }
]
```